**If my repo has no stale branches at all, the commit-commands plugin's `clean_gone` command just finishes silently, doesn't it? I'd like some sign that it ran.**

It is not meant to be silent. The `clean_gone` command, from the commit-commands plugin in anthropics/claude-plugins-official, tells Claude: "If no branches are marked as [gone], report that no cleanup was needed." A [gone] branch is one that was deleted on the remote but still exists locally. When such branches do exist, Claude is instructed to provide feedback on which worktrees and which branches were removed. The command therefore asks for a report in both cases, either an account of what was removed or a statement that no cleanup was needed.